The weighbridge server at a recycling plant uses HTTPS with a certificate signed by the plant's own certificate authority (CA). A developer plans to overwrite the trust file with that CA's certificate so Claude can look up truck loads.

Overwriting is the mistake. In a Claude Enterprise MCP (Model Context Protocol) tunnel, an `https://` route whose private CA isn't in the proxy's image needs `upstream.tls.ca_file`, set to a bundle that holds this CA and is mounted in the proxy's container. All routes share the proxy settings, so keep every CA that the bundle already contains and add the new one alongside.

```yaml
upstream:
  tls:
    ca_file: <path of the mounted bundle>
```

Put this in `config/mcp-proxy.yaml` on Docker Compose, or under `gateway.config` in chart values. Had the CA been public or added to the proxy's image, the setting would be `upstream.tls.include_system_cas: true`.